Two `display` values in the Claude API's `thinking` setting work only with a beta. Choose `"titles"` for thinking titles and send `thinking-display-titles-2026-12-01`; choose `"updates"` for progress updates and send `thinking-display-updates-2026-08-18`. A misspelled or otherwise unknown value, or `"updates"` with its beta left off, leads to this 400 `invalid_request_error`:

```text
thinking.{type}.display: Input should be 'summarized', 'omitted'
```

Switching to a listed value also clears the error.